**Troubleshooting: the Claude Tag API won't add a plugin to a Bundle**

*Applies to:* the Claude Tag API (beta, Claude Enterprise organizations only). A Claude Tag Bundle, identified by a `capp_` ID, supplies Claude with tools in Slack and holds a list of plugins to load into Claude's sessions.

*Symptom:* You send an updated list containing a new `plugin_` ID, and the plugin isn't accepted.

**Check 1: Does the key have the write scope?** Adding a plugin takes an Enterprise Admin API key with `write:claude_tag`. That one scope covers the add. If the key has it already, granting `read:plugins` or `read:claude_tag` won't help the add go through, since those scopes serve to find plugin IDs and to read the current list.

**Check 2: Is your organization one with restricted changes?** Certain organizations can't add plugins through the Claude Tag API. They're called organizations with restricted changes, and organizations that store data outside the US are among them. That is one example of the category and not its full definition, so an organization can't rule itself out on data location alone.

**Check 3: Is the plugin eligible?** Bundles come with rules and limits that decide which plugins can be added, which rules the list's entries must follow, and which limits apply to the list. The API refuses a plugin that doesn't meet the conditions for adding plugins. Look these up under "Claude Tag Bundle rules and limits".

**If you're restoring a plugin that you removed:** the API can't add some removed plugins back, such as one that's limited to a group of members. An organization with restricted changes might be unable to add any of them back, so such an organization should think carefully before it sends a shorter list.